**Three trust Sids: `AnthropicRolesAssumeWithExternalIdAndPurpose`, `AnthropicRolesNameTheirPurpose`, `OnlyNamedRolesMayRemove`**

Together these form the trust policy of the transcripts and review roles in the review-only Amazon S3 Terraform file for Enterprise Frontier Safeguards (EFS).

- `AnthropicRolesAssumeWithExternalIdAndPurpose` allows `sts:AssumeRole`.
- `AnthropicRolesNameTheirPurpose` allows `sts:SetSourceIdentity`.
- `OnlyNamedRolesMayRemove` denies `sts:AssumeRole` under its conditions.

The two Allow statements share four tests: `aws:PrincipalOrgID`, the role's `sts:SourceIdentity` values, its caller ARN pattern, and a caller that isn't a role under a path. `sts:ExternalId` is tested by the first alone.